Upgrading models isn't on this quarter's plan for a car-wash membership app, which still runs on `claude-sonnet-4-6`. Its developer is tired of using regular expressions to dig JSON out of Claude's prose and asks whether a cleaner approach requires moving to a newer generation.

It doesn't. Structured outputs, the stable Claude feature that returns JSON fitting a supplied schema, is supported on `claude-sonnet-4-6`. Six 4-series models support it in total. Four are Opus models: `claude-opus-4-8`, `claude-opus-4-7`, `claude-opus-4-6` and `claude-opus-4-5-20251101`. The remaining two are `claude-sonnet-4-6` and `claude-haiku-4-5-20251001`. Two of these IDs end in a date suffix, the Opus 4.5 and Haiku 4.5 entries, while the other four don't. The app can keep its current model and replace the regular expressions with a schema.